**`Monitor(tail *)` as a hook `if` condition**

`Monitor(tail *)` is an example of an `if` condition on a Claude Code hook. As of version 2.1.314, a condition of this kind is matched against the shell commands of the Monitor tool. The matching works as it does for the Bash tool, where `Bash(tail *)` matches Bash's commands.

```
Monitor(tail *)
Bash(tail *)
```